To stop an issuer outage from keeping a withdrawn signing key accepted indefinitely, the Claude Tag Custom Gateway sample trusts fetched keys for no more than one hour after the last successful fetch. Once that hour passes, tokens from that issuer receive 503 until the gateway fetches keys successfully. The gateway fetches keys only on incoming requests, so after an idle period longer than the limit, the next request triggers a refetch and gets 503 should it fail. The setting behind this is the key age limit, `MAX_KEY_AGE_SECONDS` in `gateway/constants.py`.